Exceeding a Claude Tag API rate limit gets an organization's request rejected, and so does Slack limiting the channel lookup of a channel setup request. Both situations produce status `429` in this beta API for Claude Enterprise organizations, and both are handled alike: pause, then send the request again. The length of the pause, in seconds, is the value of the response's `retry-after` header.